A cloud engineer manages several AWS accounts and has lost track of which bucket his colleagues connected to the company's Anthropic organization. He needs the account number, bucket name and region so he can find it on the AWS side.

Those details come from List External Storage, the beta Claude API endpoint `GET /v1/organizations/external_storage`. In its example response, an AWS-backed External Storage carries a `provider_config` object that describes where the storage lives:

```json
"provider_config": {
  "account_id": "111122223333",
  "bucket_name": "acme-safety-retention",
  "region": "us-east-1",
  "type": "aws"
}
```

The `type` value `"aws"` names the provider. Alongside it, `account_id` holds the account number as a string, `bucket_name` names the bucket, and `region` gives its region. He can read those three values from an entry and match them against his own accounts.